An OAuth-protected tool server is still usable from Claude's Messages API. With a Bearer token in hand, the developer adds it as a string to the same object that holds the Model Context Protocol (MCP) server's `type`, `url` and `name`, for example `"authorization_token": "YOUR_TOKEN"`. That object is the server's entry in `mcp_servers`, and `authorization_token` is the optional property through which the MCP connector, in beta, authenticates to servers that require it.